The context window of Claude Fable 5.2 holds 1M tokens, and that size applies by default. Claude Mythos 5.2 has the same 1M token default. Output has its own limit on both models: each request can produce up to 128k output tokens. The model names for these two are `claude-fable-5-2` and `claude-mythos-5-2`.